**The lifecycle of an environment in Claude Managed Agents**

An environment in Managed Agents (beta `managed-agents-2026-04-01`) is a reusable template for the containers in which sessions run. Six REST operations cover its life.

| Step | Request |
| --- | --- |
| Create | `POST /v1/environments` |
| List | `GET /v1/environments` |
| Get one | `GET /v1/environments/{id}` |
| Update | `POST /v1/environments/{id}` |
| Delete | `DELETE /v1/environments/{id}` |
| Archive | `POST /v1/environments/{id}/archive` |

Listing is paginated, and its two parameters are `limit` and `page`. An inventory script therefore has to walk the pages instead of trusting the first response.

Updates use `POST` on the environment's own path. They are forward-looking: new containers get the changed configuration, and existing sessions hold on to the one they were given originally. An edit to the template does not reconfigure a session in progress.

There are two ways to retire an environment. Deleting it returns status 204. Archiving it leaves it in a read-only state, in which sessions that already use it carry on and new sessions can no longer reference it. Archive is terminal. No unarchive operation exists, so it is not a pause switch that can be flipped back. A team that archives an environment and then needs the same setup for new sessions has to create another environment.

Update and archive share one property: neither disturbs existing sessions. They differ in what new work sees. After an update, new containers use the revised config. After an archive, new sessions cannot use the environment at all.